Tokens for the model relay at an airline's maintenance division expire quickly, so a developer wrote a script that keeps rewriting an environment variable for the parts-lookup agent. The relay takes the same requests as the Claude API, and the agent runs on a self-hosted Claude Managed Agents server.

The default provider suits a Claude API-format gateway with one long-lived credential. Three situations call for the `gateway` provider with format `anthropic-messages` instead: short-lived tokens, a credential in another header, or the gateway's own model IDs.

```yaml
inference:
  provider: gateway
  gateway:
    url: "https://llm-gateway.example.com/v1/messages"
    format: anthropic-messages
    model_map:
      claude-sonnet-5: "corp-claude-sonnet"
```

For this format, `url` holds the complete address of the gateway's Messages route and contains no `{model}` placeholder. Short-lived tokens are configured in the `inference.credentials` block with `supplier: oauth_exchange`.